To handle a complex request, Claude can split it into smaller parts, look deeply into each part across hundreds of internal and external sources, and assemble the findings into a comprehensive report at the end. A user gets this behavior by toggling on the Research button. Anthropic introduced it on May 1, 2025 under the name advanced Research.